Automated misuse review is a part of Anthropic's Enterprise Frontier Safeguards that, according to KPMG US Vice Chair Todd Lohr, helps provide an additional layer of oversight. As he described it in November 2026, it continuously evaluates how AI systems are being used and flags signs of serious misuse for KPMG's team to review. Lohr said organizations need this because, as AI becomes more powerful and autonomous, potential misuse, emerging risks, and unintended outcomes must be identified at a scale manual processes can't support.